A consulting firm's receivables clerk sees a client's payment arrive on-chain and wants likely invoices ranked for her.

For inflows, the `tres-invoice-bill-matching` skill in the TRES Finance plugin for Claude Code has Claude try TRES's backend suggestions first, because they are pre-computed and ranked. The IDs passed in identify sub-transactions, the parts of a transaction:

```graphql
query Suggest($subTxIds: [String]!) {
  subTransactionToInvoiceMatchSuggestions(
    subTransactionId_In: $subTxIds, minScore: 0.3, ordering: "-score", first: 10
  ) {
    results {
      id score confidenceTier
      scoreBreakdown { txHashMatch primaryMatchFactors }
      invoice {
        id invoiceId invoiceNumber customerName origAmount balance dueDate billingStatus
        integration { integratedApp companyName }
      }
    }
  }
}
```

Each result carries a `score`, a `confidenceTier` and a `scoreBreakdown`. The skill warns that this endpoint is invoice-only. Her colleague in payables would get nothing from it, since the schema exposes no backend bill-suggestion query. For bills, which are outflows, Claude goes straight to the fallback search of `erpBills` by amount and date.